Claude Code appears in Anthropic's Compliance API according to where it runs. The local session endpoints return a session that a user runs on their own machine while signed in with their Claude Enterprise account. A Claude Code cloud session is different: neither the local nor the remote session endpoints return it, unless it belongs to a project in the new projects experience, whose coverage is in beta.